**I copied the organization ID straight out of List organizations, triple-checked it, and the Compliance API settings endpoint still gives me a 404. What am I doing wrong?**

Your ID is fine. `GET /v1/compliance/organizations/{organization_id}/settings` has three causes for its 404 `not_found_error`, and verifying the ID against List organizations eliminates two of them: an organization your key doesn't cover and a value that isn't a valid UUID. The remaining cause is that the settings endpoint is not enabled for your parent organization.

The message won't say so, because it reads "not found in this organization's hierarchy" whichever cause applies. Once a known-good ID keeps returning 404, contact your Anthropic representative about the settings endpoint.